A research systems administrator is told that the discovery department wants Claude to answer questions over its Benchling records next month. The company is a Benchling customer, and she needs to confirm whether that alone is enough.

It is not. The Benchling integration in Claude, a remote connector to Benchling R&D platform data, is open to Benchling customers who meet three criteria:

1. Benchling AI (Deep Research) is enabled in their tenant.
2. They have API access, meaning the V3 APIs, including the AI Agents endpoint.
3. Benchling remote MCP is enabled for their tenant.

She can check each item against the company's tenant before announcing a start date. More details on accessing the integration are in Benchling's MCP Server Documentation. Once the criteria are met, what remains is connecting Claude to the Benchling connector and authenticating with Benchling login credentials.